**I made an annotated service account on Azure Kubernetes Service for self-hosted Claude Managed Agents. Is creating it enough, or does the chart need to hear about it?**

The server chart needs two values from you. Set `server.serviceAccountName` to the name of the service account, and, because you are on Azure Kubernetes Service, set `server.azureWorkloadIdentity` to `true` as well.

Confirm the annotation too. The service account has to carry your cloud's workload identity annotation, and the chart's `values.yaml` names it, so compare yours with what that file says. For AWS or Google Cloud, the annotated service account and `server.serviceAccountName` are the whole procedure, since `server.azureWorkloadIdentity` is the extra step for Azure Kubernetes Service. Workload identity is the route on Kubernetes because the chart passes no AWS, Google Cloud, or Azure variables.